**Q: Everyone on our team started seeing `overloaded_error` from the Claude API around the same time. Should we go looking for a bug in our payloads?**

No. `overloaded_error` is the error type attached to HTTP 529, and it describes the state of the service. The Claude API sends it when demand is high or when service capacity has been reached. A malformed payload would normally show up as a 400 `invalid_request_error` instead, and that one is not retryable.

A 529 is temporary and retryable, so the identical request can succeed once the load eases. Send it again with exponential backoff, meaning that you wait longer after each failed attempt.